**Does a Claude Mythos model outlast the matching Fable model?**

*Quick one: same version number, different end dates?*

The tentative retirement dates match, version by version. On Anthropic-operated platforms:

| Models | Not sooner than |
| --- | --- |
| `claude-fable-5`, `claude-mythos-5` | June 9, 2027 |
| `claude-fable-5-1`, `claude-mythos-5-1` | September 1, 2027 |
| `claude-fable-5-2`, `claude-mythos-5-2` | November 9, 2027 |

All six are Active, which means fully supported and recommended for use.

The exception is `claude-mythos-preview`. It was deprecated on June 9, 2026, so it's still functional but no longer recommended, and its retirement date is yet to be announced. Partner-operated platforms such as Amazon Bedrock set their own schedules.